Knowing whether a Claude application performs well in every language it offers takes measurement in each of those languages. This includes languages outside Anthropic's benchmark table, because Claude is capable in many languages that were not benchmarked there and developers should test the ones relevant to their use case. The approach is to set success criteria and apply general evaluation methods language by language, using the guide titled "Define success criteria and build evaluations".